# The M&A module of the corporate-legal cold-start interview

The corporate-legal plugin in Anthropic's claude-for-legal repository is configured through a skill named cold-start-interview, which questions the user about their practice and records the answers in the plugin's config file. Part 2M is the M&A module. It takes about 4–6 minutes and runs only when M&A is one of the user's active modules. Five topics make it up: deal posture, diligence structure, issues memo format, sell-side specifics, and the closing checklist and deal team briefing. The results go under the `## M&A` heading of the config.

Deal posture comes first. Claude asks whether the company is buy-side, sell-side or both, but the answer is only a house default, since most companies have experienced both over time. The actual side for a live deal is captured by the per-deal `--new-deal` flag. Claude also asks whether the company is a serial acquirer with a standard playbook or designs each deal from scratch, and whether corp dev, legal, outside counsel as lead, or a mix runs deals.

On diligence structure, the skill tells Claude to ask for documents before asking questions. A standard diligence request list or prior issues memo lets Claude extract the category structure, materiality thresholds and house format and skip the matching questions. When nothing is shared, Claude asks whether the request list is organized by function or by document type, what the materiality threshold is, which virtual data room (VDR) is usual, such as Intralinks, Datasite, Box or SharePoint, and whether AI-assisted review tools such as Luminance or Kira are used.

The module ends with logistics: where the closing checklist lives (Excel, Smartsheet, a deal management tool), who owns updates to it, how and how often the deal team is briefed, and what the business side actually reads versus what is for the file.